Running the same cost report twice can give different numbers for the newest dates, because recent cost in the Usage and Cost Analytics API is not yet final. The last day in a range carries a further risk: it might be only partial. For a week-over-week comparison of Claude Enterprise members, the way to leave that day out is to slide the whole window back 1 day. Both ends move together, so a query from `"2026-06-09T00:00:00Z"` to `"2026-06-23T00:00:00Z"` becomes `"2026-06-08T00:00:00Z"` to `"2026-06-22T00:00:00Z"`. The parameters holding those dates are `starting_at` and `ending_at`.